**Q: I'm expecting the project list in Anthropic's Compliance API to show the newest projects first. Is that how it sorts?**

It sorts the other way. `GET /v1/compliance/apps/projects` lists project metadata with filtering capabilities, and results are ordered chronologically in ascending time by `created_at`, so the oldest projects appear first.

A single project has two more operations on its own path:

```
GET    /v1/compliance/apps/projects/{project_id}
DELETE /v1/compliance/apps/projects/{project_id}
```

The GET returns detailed information for that project, and the DELETE deletes the project for compliance purposes.